**What does `jwt_kid_not_in_jwks` mean I should check? It showed up when our Idira Secure Workload Access token was exchanged for Claude API access.**

Start with the issuer attached to your Workload Identity Federation rule. It must have the issuer URL of your Secure Workload Access (SWA) trust domain. It must not have your Kubernetes cluster's issuer URL, even if the workload is a pod, because the token being exchanged is a JWT-SVID (a short-lived SPIFFE identity JWT) issued by SWA. You can derive the SWA issuer URL from the trust domain's `jwt.discovery_endpoints.oidc_discovery_url` by removing `/.well-known/openid-configuration` from the end. If the registered URL is already the SWA one, the next thing to investigate is key rotation and caching.